# Pre-launch checklist: page-controlled text in the browser use tool

A webpage can place words in front of Claude through more than its visible content. When an application runs the Claude API's browser use tool (`browser_toolset_20260801`), its executor, the code that carries out Claude's browser calls, returns several other strings that originate with the page. Check each one before deployment.

**Tab URLs.** The executor reports open tabs in a `browser_state` block, whose `tabs` entries become text for Claude. URLs are rendered verbatim, which makes them a prompt-injection surface.
- [ ] Page-supplied URLs are sanitized before they go into `tabs`.

**Tab titles.** The API escapes double quotes and backslashes in titles at render time.
- [ ] The executor adds no escaping of its own, since that would reach Claude double-escaped.
- [ ] Suspicious titles are shortened or dropped.

**Download entries.** These travel in the block's `state_changes` field, and their `url`, `path`, and `error` values also become text that Claude reads. The API quotes and escapes them the way it handles titles.
- [ ] All three values are treated as untrusted.

**Console and network logs.** The optional members `read_console` and `read_network`, off by default, help Claude find the failed request behind a spinner or the script error behind a dead button without taking screenshot after screenshot. Their entries often hold secrets, such as tokens in request URLs.
- [ ] Credential-like values that shouldn't enter Claude's context are redacted.
- [ ] Very long entries are truncated.

**API limits.** A block holds up to 100 tabs and 200 state changes. Every `tab_id`, `title`, and `url` is capped at 4,096 characters and may contain no control characters (newlines included) or Unicode line or paragraph separators, and `tab_id` can't be empty.
- [ ] The team treats these limits as a minimum. A title can satisfy all of them and still contain an injected instruction.